Who chooses the amount of thinking when a request goes to Claude Opus 4.6 or later, Sonnet 4.6 or later, or Fable and Mythos 5/5.1/5.2? Under the recommended setup, the model does: it determines dynamically whether to think at all and how far to go. The name of this mode is adaptive thinking, and it is the one that developers should pick for Claude 4.6+ models on the Claude API.